A client that talks to the Claude API over raw HTTP, with no SDK, may want the files of a single Claude Managed Agents session. It does so by filtering the Files API listing with `scope_id`, set to the session's ID. Although the Files API itself is out of beta, this filter requires the Managed Agents beta, so the request also sends the header `anthropic-beta: managed-agents-2026-04-01`.